Long policy explanations in an airline's crew-scheduling assistant arrive slowly, so the developer has been trimming prompts to force shorter answers. The assistant uses Claude Fable 5.2 on Microsoft Foundry (hosted on Anthropic).

Fast mode lets the answers stay full while arriving sooner: it runs the same model at up to 2.5x higher output tokens per second, at premium pricing. Microsoft Foundry (hosted on Anthropic) has it available through the Messages API for two models, Claude Fable 5.2 and Claude Mythos 5.2.

Each comes under a separate model ID with a `-fast` suffix, and for Claude Fable 5.2 that ID is `claude-fable-5-2-fast`. The developer points requests at a deployment of that fast mode model and omits `speed`, because on Foundry the deployment determines the speed. Claude Opus 5.5 in fast mode is listed under the other hosting option, Microsoft Foundry (hosted on Azure).